# Outbound and inbound files in the Claude Code Telegram plugin

The `telegram@claude-plugins-official` plugin, which connects a Telegram bot to a Claude Code session, treats files leaving the assistant differently from photos arriving from the user.

| | Assistant to Telegram | Telegram to assistant |
| --- | --- | --- |
| Mechanism | The `files` input of the `reply` tool | Download on arrival |
| Location | Absolute paths passed in `files` | `~/.claude/channels/telegram/inbox/` |
| Images | `.jpg`, `.png`, `.gif` and `.webp` are sent as photos with inline preview | Telegram compresses photos |
| Documents | Other file types are sent as documents | The way to deliver an original file |

**Outbound.** A `reply` call takes `chat_id` and `text`. It can add `reply_to`, a message ID for native threading, and `files` for attachments of up to 50MB each. The tool chunks the text automatically, sends the files afterward as separate messages, and returns the sent message ID(s).

**Inbound.** A photo sent to the bot is saved in the inbox directory, and its local path is included in the `<channel>` notification, which lets the assistant `Read` it. A user who needs the original should send it as a document by long-pressing and choosing Send as File.

**Why inbound photos are fetched at once.** Telegram's Bot API offers no message history and no search, so the bot sees a message only as it comes in. A photo can't be retrieved later, which is the reason for the eager download and for the absence of a `download_attachment` tool for historical messages. No `fetch_messages` tool exists either. The plugin's README says that an assistant needing earlier context will ask the user to paste or summarize it.